**Q: We pushed a device-management profile to Claude Desktop and users got a restart dialog immediately. I expected `relaunchEnforcementHours` to give them time. Is it being ignored?**

In one specific case the delay no longer applies. Claude Desktop v3.1623.0 (2026-10-20) changed the restart in third-party (3P) deployments when three conditions meet: the device-management profile sets more than the app-behavior keys, it is applying for the first time, and the app is running on a user's own saved configuration.

Under those conditions the restart dialog appears right away instead of after `relaunchEnforcementHours`. If you are bringing self-configured users under management with such a profile, tell them to expect the dialog as soon as it applies.